**Q: Two annoyances when rebuilding claude-agent-sdk-python wheels all afternoon: the script downloads the CLI when I already have it, and sometimes I want the bundled copy gone afterwards. Any flags for these?**

The Claude Agent SDK for Python build script has a flag for each case:

```bash
# Use the existing CLI and do not download it
python scripts/build_wheel.py --skip-download

# Clean the bundled CLI after building
python scripts/build_wheel.py --clean
```

Normally `scripts/build_wheel.py` starts by downloading the Claude Code CLI for your platform. With `--skip-download` it skips that step and uses the existing CLI, which suits repeated builds. With `--clean` it cleans up the bundled Claude Code CLI once the build has finished.